"Describe the task" is step one of Claude Managed Agents onboarding. The user says what the agent should do and what kicks it off, whether a person, an event or a schedule. Nothing is configured until that answer is complete. The agent config is then drafted from the description and presented as a proposal, after which come the environment and a live test session.